`org_data_export_started`, `org_data_export_completed` and `org_data_export_accessed` are Claude Compliance API activity types for organization data exports. The first two mark the beginning and the completion of an export. The third records that the export file was accessed or downloaded via a signed URL. A separate type, `org_data_residency_updated`, records an update to the organization's inference data residency settings. `GET /v1/compliance/activities` lists them all.